**Changing a product roadmap with a slash command**

A product manager who wants Claude to build a roadmap, revise one, or reorder its priorities can type a slash command and then describe the change. That command is `/roadmap-update`, and the text that follows it is the update description:

```
/roadmap-update $ARGUMENTS
```

The command runs the roadmap-update skill, defined in `product-management/skills/roadmap-update/SKILL.md`. That file belongs to the Product Management plugin in Anthropic's GitHub repository anthropics/knowledge-work-plugins.